A user who has said once that they are a non-lawyer should not have to repeat it for every legal plugin they add later. The Legal Builder Hub handles this by storing the role in its config under `## Who's using this`, with the connector results beside it under `## Available integrations`. Later plugins and skills with a non-lawyer mode look up this Role signal instead of re-asking, and where appropriate the `recommend` and `qa` outputs are shaped for non-lawyer readers. Both headings are written by Part 0 of the `legal-builder-hub` plugin's `cold-start-interview` skill.